**Q: My playground demo was built on a model before its launch. Am I right that I have to run it again on the public model before submitting?**

Yes. The pre-flight checklist for anthropics/claude-code-playground, `_template/PREFLIGHT.md`, requires every entry to be built on, or re-run on, publicly available models only. Work done before a launch can still qualify, provided it is re-run on the public model before it lands in the repository, which the README template in `_template/README.md` also states. The checklist item has a second half: no unreleased models or features may be used or mentioned. An entry that runs on a public model but names an unreleased feature somewhere still fails this item.